**Troubleshooting: Context Growth and Compaction Behavior in the Anthropic Python SDK**

These entries cover SDK-based context compaction with the `compaction_control` parameter, as described in the Claude Cookbook recipe of November 24, 2025. Compaction replaces an agent's long conversation history with a summary.

**Token usage climbs steadily as the agent works through a queue.**
Tool results are piling up in the history. In a customer service agent that handles 20-30 tickets one after another, the output of every classification, knowledge base search and drafted response is kept, and the result is linear token growth. With `compaction_control`, usage is monitored on each turn and the history is compressed after a threshold is exceeded.

**A user turn appears that the application didn't write.**
This is part of the mechanism. Once usage crosses the threshold, a summary prompt is injected into the conversation as a user turn, and the model answers it with a summary.

**Earlier messages have disappeared.**
Clearing the history is the intended next step. After the summary is generated, the conversation resumes with only that summary, and the task continues on the compressed context.

**The output contains `<summary></summary>` tags.**
The model wraps its compaction summary in these tags. They exist to help guide the model, and they aren't parsed.

**Summarization should cost less, or the model is an older one.**
Both cases are reasons to use SDK-based compaction. It is useful on older models and when a different, cheaper model should do the summarizing. For Opus 4.6, server-side compaction is the recommended option, and it needs no SDK-level configuration.